**An answer that never mentions its retrieved material**

The sample reply from claude-2.1 in the Claude Cookbook's Pinecone retrieval-augmented generation notebook (February 18, 2024, Python) opens straight away with advice: "To get your daughter more interested in science, I would recommend getting her an age-appropriate science kit or set that allows for hands-on exploration and experimentation." Nowhere does it refer to the product descriptions that were retrieved from Pinecone and placed in the prompt. The prompt asked for exactly that, since `create_answer_prompt` closes its Human turn with the line "Do not reference the search results in your answer."